Archiving or deleting a vault or vault credential in Claude Managed Agents (beta) is the wrong way to begin a replacement from inside a `limited` sandbox. Once the archive or delete call succeeds, the old vault credential can't be used again. That stays true even if the following call, the one meant to save the replacement, fails. Calls that save vault credentials should come from your own machine, CI or servers.